**Is PlayMCP something I can add to Claude, or is it only a separate service?**

PlayMCP can be added to Claude. It has a listing in the Claude marketplace on claude.com, at https://claude.com/marketplace/plugins/playmcp. The listing describes it in one line, "Connect and use PlayMCP servers in your toolbox", and offers an "Add to Claude" option, which opens in a new tab. The servers named in that description are MCP servers, and the toolbox is the place where a user adds the ones they want. The PlayMCP listing says those servers are then used through the Connector.